Tomasz runs Claude Code on a Linux server and asks Claude to stop some stray background jobs. He remembers a similar request once ending his whole session in the middle of a turn, and he has avoided asking since.

Claude Code now guards against that. When a Bash tool call contains a `pkill` or `pkill -f` command, Claude Code tests the pattern with `pgrep`. If its own process ID shows up in the result, it refuses to run the command, because the pattern would match the Claude Code process itself.

Tomasz's memory fits an older release: before v2.1.214, the command ran on Linux, and a matching pattern killed the Claude Code session mid-turn. The refusal happens on Linux only, so he shouldn't count on it when working on another operating system.